`post-session` is a lifecycle hook, a script that a Claude Code self-hosted runner executes on the runner host around a session. It runs after the Claude Code child process has exited and before the runner tears the workspace down. Typical jobs for it are pushing a snapshot branch of uncommitted changes, archiving logs, and emitting a session-ended event to your own systems. Self-hosted environments are in public beta on Team and Enterprise plans.